**Q: I've used the Anthropic Terraform provider for a while, and I assumed `anthropic_beta_agents` only shows per-tool settings for the agent toolset, with no toolset default. Is that right?**

No, there is a default block too. In the `anthropic_beta_agents` data source, `agent_toolset_20260401` has a `default_config` alongside its per-tool `configs`. The full path is `items.tools.agent_toolset_20260401.default_config`, and it exposes two read-only attributes: `enabled`, a Boolean, and `permission_policy`, the permission policy for tool execution. That policy has three nested attributes, named `always_allow`, `always_ask` and `auto`.

The pair of attributes matches what the `write` tool's configuration exposes at `items.tools.agent_toolset_20260401.configs.write`, which also has `enabled` and `permission_policy`. Since the provider is beta pre-release software, breaking changes are possible as development continues.